"Applying AI Fluency to learning materials and assignments" is Lesson 4 of the AI Fluency for Educators course on Claude Academy. It shows educators how to build teaching materials with an AI assistant, covering what students actually work with, from lecture slides to assessments. The lesson applies the 4D framework, whose four parts are Delegation, Description, Discernment and Diligence. Its other stated goals are using established context for coherent development, applying systematic quality control through Discernment, and producing materials that work together as an integrated learning experience.